The default Kubernetes template for SPIFFE IDs in Idira Secure Workload Access (SWA) is:

```text
spiffe://<trust-domain>/<node-group>/ns/<namespace>/sa/<service-account>
```

Filling it in gives the ID that a Claude federation rule matches. When spiffe-helper fetches the JWT-SVID (the identity token exchanged for Claude API access), SWA identifies spiffe-helper itself, so the values must describe where spiffe-helper runs. In Kubernetes, supply the pod's namespace for `<namespace>` and the pod's Kubernetes service account for `<service-account>`.